**Q: My Claude Code install died halfway with `curl: (56)`. What should I try first?**

Check whether your machine can reach `downloads.claude.ai`. With the piped install command, `curl: (56) Failure writing output to destination` and the related `curl: (23)` error both mean Bash got an incomplete script, so connectivity is the first thing to test.

If the server is reachable, the failure was probably intermittent, and you can simply retry:

```bash
curl -fsSL https://claude.ai/install.sh | bash
```

An alternative install method is also an option. On macOS, for example, Homebrew installs Claude Code with `brew install --cask claude-code`. Keep in mind that a Homebrew install, unlike a native install, doesn't update itself by default.